**`available` as a resumption type**

`available` is the value of `stop_details.resumption`'s `type` that allows a timed-out turn to be resumed. It is read on a Claude Messages API response with `stop_reason: "server_timeout"`, which only requests that enable Resumable Messages (beta) receive. When the type is `available`, the same `resumption` object holds the token for resuming the turn. Every other type is the no-token case, covered in Resumable Messages troubleshooting under "The response has no token."